**An onboarding form that asks different questions**

A cycling-apparel brand's tools developer builds a form that managers fill in when a new hire needs Claude. The draft has one dropdown, "role," for engineers who build with the Claude API and for marketers who use claude.ai alike.

The form has to branch, because roles are arranged differently in the two kinds of organization.

In a **Claude Console organization**, for building with the Claude API, roles exist at two levels. Each member has one organization role, such as admin or developer, plus a role in each workspace they can use. A workspace is a division of the organization, such as one per team. The engineer branch asks for one organization role and then one role per workspace.

In a **Claude Enterprise organization**, for Claude apps such as claude.ai, each member has one organization role, such as primary owner, organization owner, or user.